# Reading context usage in the Python Agent SDK

In an interactive Claude Code session, the `/context` command draws a grid of context usage. The Python Agent SDK exposes the payload behind that grid through `ClaudeSDKClient.get_context_usage()`, which returns a `TypedDict` named `ContextUsageResponse`. Since the payload is the one Claude Code renders, it mixes token counts with display fields such as `color` and `gridRows`.

Three numbers describe the window. `totalTokens` is how much context the session currently uses. `maxTokens` is the window against which that usage is measured, which is the model's context window unless a lower auto-compaction window applies, in which case it is that lower window. `rawMaxTokens` holds the same value as `maxTokens`, so it is not a separate way to read the model's full window.

Eleven keys are required: `categories`, `totalTokens`, `maxTokens`, `rawMaxTokens`, `percentage`, `model`, `isAutoCompactEnabled`, `memoryFiles`, `mcpTools`, `agents` and `gridRows`. The `categories` list holds `ContextUsageCategory` entries, and each one carries `name`, `tokens`, `color` and an optional `isDeferred` flag.

Other keys are optional: `autoCompactThreshold`, `slashCommands`, `skills` (skill usage with a frontmatter breakdown), `messageBreakdown` (message tokens by type) and `apiUsage`. The type also declares `deferredBuiltinTools`, `systemTools` and `systemPromptSections` as optional, but those three are absent from the response.

```python
def summarize(usage):
    # usage is the value returned by get_context_usage()
    print(usage["model"], usage["totalTokens"], "of", usage["maxTokens"])
    for category in usage["categories"]:
        print(category["name"], category["tokens"], category.get("isDeferred"))
    print(usage.get("messageBreakdown"))
```

Required keys can be indexed directly, while optional keys call for `.get()`.